# Finding who created a chat project

To see who set up a given Claude chat project, an organization on a Claude Enterprise plan can read the creator's tagged user ID and email address from its project analytics. They come as `id` and `email_address` in a small object whose `type` is always `"user"`. Two situations produce null instead: the creator's account is gone, or the project was deleted before attribution was recorded. The object is the `created_by` field in Get Chat Project Usage rows, fetched from the Claude API with a `read:analytics` key.